Timing decides whether a `TLS certificate reloaded` entry is the one you need. On Docker Compose, a Claude Enterprise MCP tunnel that is adopting a certificate authority (CA) that setup added needs an entry logged after setup ran; an earlier one is disregarded. If none shows within 2 minutes, the fallback is creating the proxy and tunnel client containers again. To look for the entry, rerun this in the install's deployment directory:

```bash
docker compose logs --since 1h mcp-proxy
```